A background job tags archived support tickets with the Claude API, and neither a person nor a screen is held up while it runs. Seconds saved per response benefit no one who is waiting, which makes `/claude-api latency-optimize` the wrong fit for this workload. For traffic of this kind, where responses have nobody waiting on them, the places to look are Batch Processing and the `/claude-api cost-optimize` subcommand.